**Message threads and repeated refusals**

A message thread on the Claude API has its own recovery step when a refusal is followed by more refusals: start another thread. The underlying behavior is that a conversation still holding a declined turn keeps getting refusals from the same model, such as `claude-sonnet-5-5`. Each of those responses has `stop_reason` set to `refusal`. If every later turn in the thread is declined, move the work to a fresh thread.